**Q: Scaling classification to more languages usually makes me worry about operations and security. How did Aura Intelligence handle that on Amazon Bedrock?**

According to Anthropic's case study, Aura Intelligence, which uses Claude in Amazon Bedrock for workforce analytics, optimized its technical operations through Bedrock's prompt caching and vector search capabilities. Automated scaling and pay-per-use pricing let Aura expand its multilingual content classification efficiently while maintaining accuracy across languages. On security, the case study's explanation is that everything stayed within AWS infrastructure, so Aura maintained robust security while it scaled its AI capabilities. Aura was already using AWS services before the Bedrock integration.